**Snapshots, not diffs: the model behind Claude Tag rule events**

A change log can record either the difference that an edit made or the state that the edit produced. For Claude Tag domain entries, the Activity Feed records the state. Adding an entry produces `ccr_agent_proxy_rule_created`, changing it produces `ccr_agent_proxy_rule_updated`, and each event describes the entry as it stands once the change is complete. This is true whether the change came from claude.ai or from the Claude Tag API, which is in beta and limited to Claude Enterprise organizations.

One snapshot answers the question "what did this entry look like afterward?" It takes two to answer "what was edited?" The link between them is `rule_id`: the reader finds the previous event with the same value and sets the fields of the two events side by side. Suppose the earlier event lists one host and the later one lists two. The extra host is the edit.

The method depends on the earlier event existing. The feed records nothing from before the Compliance API was first turned on or while it is off, so an entry created in such a period has no creation event to compare against.

The method also has a blind spot. Rule events never hold the text of path patterns or path prefixes, so rewording one leaves no trace in the compared fields. The current text comes from reading the domain entry or, for a rule that belongs to a Bundle credential, from reading the credential. A read-only credential is the exception, as its paths appear only in claude.ai.